**`cache_read_input_tokens` climbs on every turn of my Claude agent loop. Good sign or leak?**

Good sign. In a healthy cached multi-turn loop on the Claude API, that field covers the whole prior prefix served from cache, so it grows turn over turn along with the conversation.

Check the other two `usage` fields to confirm the full pattern. `cache_creation_input_tokens`, the tokens written to cache, should be roughly the previous assistant output plus the newly appended input, which is small relative to the conversation. `input_tokens`, the part billed at full price, should be just the tail after the last breakpoint, the point where the cached prefix ends. Growing reads, small writes and a short uncached tail together mean the loop is caching properly.